Freelancers use a certain Mac app to draft client proposals. Its developer wants the keyless app to measure a long brief before sending it, send it to Claude, and perhaps later handle other Claude API jobs from the same device.

With App Attest, which authenticates iOS and macOS apps without a shipped API key, the first two goals are covered and the third is not. The access tokens that Anthropic issues to a device can do only two things: send messages and count tokens.

Each token is also scoped to the workspace of the app's registration and expires after 1 hour. A long drafting session needs no renewal code, since the Claude for Foundation Models Swift package (beta, requires the OS 27 betas) requests new tokens as they expire.